**The Atlas migration guide for Voyage AI platform keys**

"Migrate your applications to use the Atlas Embedding and Reranking API" is a guide in the MongoDB documentation, located at https://www.mongodb.com/docs/voyageai/tutorials/migrate-to-atlas/. It is the place to look for developers whose API key came from the Voyage AI platform instead of MongoDB Atlas. The Atlas Embedding and Reranking API is the HTTP service that returns Voyage AI embeddings, and it is accessed with model API keys created in an Atlas project.